# Design note: what Google's audit logs show about Claude Tag's Google Cloud identity

With a Google Cloud identity connection, Claude Tag presents a short-lived token to your workload identity provider, may then act as a service account, and finally calls a Google API. Google's Data Access audit logs give a record of this activity, with limits worth knowing before you rely on them.

**Enable them ahead of time.** These logs are off until you turn them on, so do it before running a test. Enable them for the Security Token Service API and for Cloud Storage, which the standard bucket-metadata connectivity check calls. When the connection uses a service account, add the IAM Service Account Credentials API.

**The Security Token Service entry.** This entry is the record of the token exchange. Its main value comes when Google refuses the exchange, because the entry can state the reason and Claude's own error message does not. Treat its absence with care. Google doesn't write an entry for every refused exchange, so an empty log is no evidence that Claude never sent a token.

**When there is no entry to read.** Fall back on the usual cause of a refused token, which is the provider's attribute condition rejecting it. Examine the organization ID in the condition first, followed by the issuer URL and the allowed audience.

**The Cloud Storage entry.** This entry identifies the caller, and what it shows depends on the form of the connection:

| Connection form | Caller in the Cloud Storage entry |
| :- | :- |
| Names a service account | The service account |
| Names no service account | The federated identity, with the agent's full subject |

An agent is Claude's identity in one Slack channel, and its subject begins with `wimse://identity.anthropic.com/org/<your organization ID>/agent/`.